In `bypassPermissions` mode, the Claude Agent SDK routes recognized critical-path removals, such as `rm -rf ~`, to your `canUseTool` approval callback. Three caveats limit that protection. The check that recognizes these removals can miss some commands. The critical-path removal prompt can be turned off. And under the sandbox's auto-allow mode, some critical-path removals inside inline scripts run without ever reaching the callback.